**Entra gives my workload a token without complaint, but Anthropic won't exchange it. Which strings should I compare first?**

Decode the Microsoft Entra token and compare two pairs, both of which must match exactly. The first is the federation issuer's `issuer_url` against the token's `iss` claim; a v2.0 token carries `https://login.microsoftonline.com/<TENANT_ID>/v2.0`. The second is the federation rule's `audience` against the token's `aud` claim; for v2.0 tokens that is the client ID of the app registration representing the Claude API audience. Look at `ver` as well. If it reads `1.0`, expect `https://sts.windows.net/<TENANT_ID>/` as the issuer and an identifier URI such as `api://<APP_ID>` as the audience. Either mismatch produces the `401` `Authentication failed` response.